**`BetaRBACRole` object**

`BetaRBACRole` is the object returned by the Claude API's Get RBAC Role endpoint, `GET /v1/organizations/rbac_roles/{rbac_role_id}`. It represents the single RBAC (role-based access control) Role whose ID was given in the path. The Claude API reference lists Get RBAC Role among its beta organization endpoints. Only Claude Enterprise organizations can call the RBAC Roles API that the endpoint belongs to.